Priya runs IT for a regional hospital network whose staff want Claude for drafting, coding and desktop tasks. The network handles protected health information (PHI) and has signed a Business Associate Agreement (BAA) with Anthropic. She would like one organization-wide switch instead of a product-by-product patchwork.

The unified HIPAA configuration is that switch. It is an organization setting on Claude Enterprise plans, meant for organizations that handle PHI and have a BAA with Anthropic. It includes chat, Claude Code (local mode), Cowork (local mode), unified Claude, Claude Code cloud sessions, scheduled tasks that run in the cloud, and Remote Control. "Local mode" means a local session rather than a cloud session. Priya should warn staff that the configuration also restricts features in these products. The organization's Primary Owner applies it, and applying it doesn't turn on cloud sessions, cloud scheduled tasks, or Remote Control.